`retry-after` normally tells a Compliance API client how many seconds to wait after a `transcript_read_server_busy` 429, the error returned when too many large session transcripts are being read at once. If the header is absent, fall back to exponential backoff: start at 1 second and double up to 60 seconds. Should the error keep recurring across runs, contact your Anthropic representative and include the `request-id` response header.